A robotics company already reviews Claude plugins that declare MCP servers or have bad scan results. Its security lead now wants to see anything not clearly low in reach, and anything lacking a finished scan.

The Plugins API for Claude Enterprise supports two stricter tests, usable singly or together. The first concerns `reach`, the value summarizing how far a version reaches on members' machines and beyond. Flag every plugin whose `reach` is anything other than `contained`. Beyond `remote`, this catches `privileged`, `null` (unclassified), and any value added later.

The second concerns the scan result. Flag a plugin when `content_scan` is `null` or `content_scan.assessment` is `null`, meaning no completed scan is reported. Check the organization's situation before adopting this one: where content scanning is off, the test can flag every plugin.